The message `each tool_use must have a single result` tells a Claude Messages API developer that `messages` contain two results for the same tool call with no response from Claude separating them. With async tools, sending two progress updates (further results with `status: "running"`) back to back can cause this 400. A gap in the history can cause it too: if a response was omitted because it was empty or because `max_tokens` cut it off, the results on either side of it become neighbors. Start by locating that pair of results.